**Porting note: Claude Fable 5.2 refusal fallbacks when a Go client moves to Bedrock**

A Go service that has run Claude Fable 5.2 (`claude-fable-5-2`) on the Claude API is getting a second deployment, with a client built from a `bedrock.With...` option. Its refusal handling needs a different setup there.

**Before the move.** The service calls `client.Beta.Messages.New` with the `anthropic.AnthropicBetaServerSideFallback2026_07_01` beta and this field:

```go
Fallbacks: anthropic.BetaFallbacksParamUnion{
    OfBetaFallbackArray: []anthropic.BetaFallbackParam{{Model: anthropic.ModelClaudeOpus4_8}},
},
```

These are server-side fallbacks: after a policy decline, the listed model re-serves the request within the same call.

**Why it changes.** Only two platforms have that mechanism documented, the Claude API and Claude Models on Google Cloud (Anthropic managed). Fallbacks are also opt-in, so a deployment without a working fallback sees refused requests stop.

**After the move.** Other platforms use client-side middleware from the SDK's `lib/betafallback` package. It is registered with `option.WithMiddleware`, and its position among the client options matters (arguments are elided here):

```go
client := anthropic.NewClient(
    option.WithMiddleware(betafallback.BetaRefusalFallbackMiddleware(...)),
    // the bedrock.With... option goes here, after the middleware
)
```

State is kept per conversation with `betafallback.WithBetaFallbackState(&betafallback.BetaFallbackState{})`.

**What to watch.** If the middleware is listed after the `bedrock.With...` option, or is passed on a single call instead of to `anthropic.NewClient`, it silently does nothing. The same ordering rule holds for a `vertex.With...` option.